**Design note: logging and data sharing are two settings on Claude Models on Google Cloud (Google managed)**

Both of these settings concern prompts and responses, and both are changed with `setPublisherModelConfig`. They differ in who can see the content.

*Request-response logging* is an Agent Platform service that records your prompts and completions. Turning it on gives neither Google nor Anthropic any access to your content. Anthropic advises retaining at least the most recent 30 days of logs, which help you understand your activity and look into possible misuse.

*Data sharing* for Claude Opus 5.6 does grant access: Anthropic can see your prompts to that model and the responses it returns. The setting exists because Covered Models, Claude Opus 5.6 included, carry a 30-day data retention requirement unless the customer qualifies for zero data retention, and sharing is how Claude Opus 5.6 satisfies it. A customer who needs zero data retention leaves sharing off and talks to the Google Cloud or Anthropic account team. Other Covered Models are enabled through the steps on each model's Google Cloud page.

The `updateMask` field names the setting that a request is changing, and our configuration scripts should always include it:

| Change | `updateMask` |
| --- | --- |
| Turn on data sharing | `dataSharingEnabledProvider` |
| Change logging | `loggingConfig` |

When we adjust logging, the `loggingConfig` mask keeps data sharing on. That matters because Claude Opus 5.6 answers with a 403 when sharing is off, unless the project is approved for zero data retention.

Data handling for this offering as a whole is governed by Google Cloud.